**Lifting the Console organization limit without a restart**

Deleting the whole managed profile isn't a restart-free way to let Claude Desktop users sign in with any Claude Console organization again, because the limit stays until the app restarts. Editing the profile works with no restart and no update: for Console sign-in, the app picks up the change shortly after its next configuration re-check. That timing holds for edits to the allowed list in `forceLoginOrgUUID` too, though those still begin the `relaunchEnforcementHours` countdown. On Claude Desktop 5.11492.0 or later, the edit that lifts the limit is removing `enforceConsoleSignInOrgList` or setting it to `false`.